`anthropic_workspace_service_account` is a resource in the Anthropic Terraform provider. It adds a service account to a workspace and gives that account a role there, so the workspace membership is managed as code. The provider is in public beta, and Anthropic warns that breaking changes may require configuration updates. Its only official source address is `anthropics/anthropic`, and `terraform init` installs it from the Terraform Registry for any configuration that uses `source = "anthropics/anthropic"`.